The thinking titles beta header, `thinking-display-titles-2026-12-01`, is rejected for HIPAA-enabled organizations on the Claude Messages API. Normally the header turns on thinking titles, which are short status lines streamed while Claude thinks. Titles aren't eligible for HIPAA readiness, so any request from a HIPAA-enabled organization that sends this header returns a 400 error. To make such a request work, omit the header and set `thinking.display` to a value other than `"titles"`.